A smart home assistant lets Claude call a tool to check conditions in a city before adjusting the heating. The developer decodes each streamed piece of the tool's arguments as JSON, and the decoder rejects almost all of them.

In a Messages API stream, the `input` of a `tool_use` block arrives as `input_json_delta` fragments. To support maximum granularity, each `partial_json` value is a partial JSON string that can break off mid-word:

```sse
event: content_block_delta
data: {"type": "content_block_delta","index": 1,"delta": {"type": "input_json_delta","partial_json": "{\"location\": \"San Fra"}}}
```

The final `tool_use.input` is always an object. The assistant can concatenate the `partial_json` strings for the block's `index` and parse the result once `content_block_stop` arrives. Running the tool is a separate step, done only when the stop reason is `tool_use`.